**Removing a channel when `enabled` can't be changed**

Usually the beta Claude Tag API for Claude Enterprise organizations wants Claude turned off in a Slack channel before removing it. Some organizations can't edit the channel's `enabled` setting at all, and for them the delete request works with Claude still on. Looking up the `slch_` ID is the only thing left of that first step. This behavior applies under a restricted compliance configuration, with zero data retention as one example.